When a server-side fallback happens partway through a streamed Claude Messages API response, one array is sent twice. Its first appearance is on the `Message` object in the `message_start` event. Its second is in the final `message_delta` event, where it lists the serving model's entries. The array is called `input_transformations`, and a request gets it by including the beta header `thinking-binding-controls-2026-08-01`.